**Q: Where can I actually run Claude Sonnet 4.6? Only through Anthropic directly, or through cloud vendors too?**

Both. Claude Sonnet 4.6 is offered on six platforms:

- Claude API
- Amazon Bedrock (bedrock-runtime)
- Claude Platform on AWS
- Claude Models on Google Cloud (Google managed)
- Claude Models on Google Cloud (Anthropic managed)
- Microsoft Foundry

Notice that Google Cloud shows up twice, once as a Google managed offering and once as an Anthropic managed one. Amazon Bedrock and Claude Platform on AWS are likewise two separate entries. Sonnet 4.6 is a legacy model with the status "Active (legacy)", so before you pick a platform for it, consider whether Claude Sonnet 5.6, the current Sonnet model, should be your target.